**Which connector offers `create_workflow`, `edit_file`, `bash`, and `commit_changes`**

Building workflows on the 3B platform through a conversation with Claude relies on a connector that comes with its own set of tools. Among the tool names it lists are `create_workflow`, `edit_file`, `bash`, and `commit_changes`. These appear on the Claude marketplace page for the Tines 3B connector, which users sign in to over OAuth with their own 3B account.